Diego is building his first chat assistant for a bicycle rental shop, using Claude through Google Cloud. He needs to send a message, keep a conversation going over several exchanges, show replies as they arrive, and get output that his code can parse.

"Accessing Claude with the API", the first module of the Claude Academy course "Claude on Google Cloud", addresses these basics. It opens with accessing the API, Vertex AI setup and making a request. It continues with multi-turn conversations, system prompts, temperature, response streaming, controlling model output and structured data. For the back-and-forth, Diego should take "Multi-turn conversations". "Response streaming" matches his wish to display replies as they come in, and "Structured data" matches his need for parseable output. A quiz closes the module.